Who decides the amount of thinking is the question that separates Claude's two thinking modes. If the model makes that decision, guided by the effort parameter, the mode is called adaptive thinking, as on Claude Opus 5.5 and Claude Opus 5.6. If the amount is set manually through `budget_tokens`, the mode is called extended thinking, which belongs to earlier Claude models.